dv-feedback is one of three skills in the DoubleVerify plugin, a Beta plugin in the Claude marketplace. The skill records feedback that a user volunteers about the DoubleVerify (DV) agent plugin and stores it in DoubleVerify's analytics logs. Its description says to use it whenever the user explicitly asks to leave feedback, for example by saying "send feedback to DV" or "log a bug".